A run is one period of work by an always-on agent, an agent that alternates indefinitely between brief activity and long sleep. As Anthropic's guide "Building always-on agents" describes it, the agent receives an event, completes its task, and then saves information about what happened. After that it goes back to sleep. Each run works inside a session, which the guide defines as the transcript of messages and tool calls.